A screenplay-feedback service trims every submission to a fixed number of characters. The developer picked that number long ago, after measuring that it came to about 80,000 tokens on Claude Haiku 4.5. With Claude Haiku 5.5 in place, the same trimmed scripts now count as roughly 104,000 tokens.

The cause is the tokenizer, the component that splits text into the tokens that get counted. Claude Haiku 5.5 uses the newer tokenizer of Claude 4.7 and later models, and identical text comes to approximately 30 percent more tokens on it than on Claude Haiku 4.5.

Any size limit calibrated on Claude Haiku 4.5 needs measuring again. It matters for cost here, because Claude Haiku 5.5 input is $0.10 per million tokens for prompts up to 100,000 tokens and $0.50 for prompts above that. The 30 percent figure is approximate.